To track down a confusing result, Ahmed wants to run Claude Code on his robotics repository with no instruction files in the context. He knows how to keep `CLAUDE.md` out but worries that the repository's `AGENTS.md` will be loaded in its place.

It won't be. The built-in agents-md plugin, which normally supplies `AGENTS.md` to a project that has no instruction files of its own, follows the engine here. Where the Claude Code engine loads no instruction files, the plugin's walk finds none and it adds none, for `CLAUDE.md` and `AGENTS.md` alike. There are three such cases:

- `--bare` without `--add-dir`
- `--safe-mode`
- `CLAUDE_CODE_DISABLE_CLAUDE_MDS`

The condition on the first case matters: it covers `--bare` only when `--add-dir` is absent. The plugin itself is not turned off by `--bare`; it has nothing to add.